**Meeting Memory by Grain: an overview**

Meeting Memory by Grain is a plugin listed in the Claude marketplace at claude.com/marketplace/plugins/meeting-memory-by-grain. Its raw material is Grain meeting recordings, and its listing says that it turns those recordings into answers, follow-ups, prep, patterns and shareable work product.

The listing breaks that purpose down into everyday tasks. A user can catch up on what changed and find the source behind a claim or decision. The user can also recover commitments, prepare for meetings and spot patterns across conversations. On the writing side, the listing says the plugin drafts evidence-backed briefs, updates and emails.

Six components come with the plugin:

1. follow-up
2. heads-up
3. prep-me
4. what-did-we-say
5. what-do-i-owe
6. where-things-stand

Each component has a short description in the listing that states what it does and when it should be used. The description of heads-up stands out because it does not depend on a question about meetings. The heads-up component draws on Grain meeting history when the user's work names a specific person, company, account or project, and it gives the user a heads-up even though the user didn't ask about meetings. The condition for heads-up is therefore a name that appears in the work itself, such as a particular company or project, and not a request to look at past conversations.